An engineering lead is scoping a meeting assistant for his company. Part of the plan is to get live sound and text out of Zoom calls, and part is possibly to run a bot for the meetings. He asks which of the Zoom plugin's skills the work will draw on.

The AI Integration guide in the Zoom plugin, a Claude plugin in Anthropic's knowledge-work-plugins repository, names two needed skills. The primary one is **rtms**, which covers real-time media access. The second is **zoom-meeting-sdk** (Linux), which the guide lists for meeting bots.

For his plan, rtms answers the first part: reaching the meeting's media while the call is running. The Linux Meeting SDK skill applies to the second part, if the team decides to build the bot.